**How `enforcement_status` is decided**

The `enforcement_status` of a Claude API user profile (`BetaUserProfile`, the beta record of a platform's end customer) takes the value of the first rule that applies:

1. `banned` while any open enforcement action is a `ban`.
2. `pending` while a restriction that an identity check can clear is open, the end user has submitted that check, Anthropic's review of it has not ended, and no open action's `reason` is `account_compromise`.
3. `restricted` while any action is open.
4. `unrestricted` while no action is open.

The field is absent under the `user-profiles-2026-09-04` and earlier beta headers.